**Reply to a teammate: will a delegation prompt fix our subagent pass rate?**

You asked whether writing delegation instructions for the Claude Opus 5.5 orchestrator would recover the passes lost by using Claude Haiku 5.5 subagents. Anthropic tested one such prompt on October 21 to 23, 2026, and it made little difference.

The test ran 134 coding tasks on Claude Managed Agents with `multiagent_20261001` orchestration: both models at `medium` effort, a single predefined subagent, and no inline agents or dynamic workflows. All agents worked through a custom shell and file editor in a per-attempt sandbox instead of the built-in tools.

With the 113-word prompt as the orchestrator's system prompt, 67.9% of attempts passed at $3.27 USD each, or $4.81 USD per pass. With nothing added, 68.8% passed at $3.35 USD, or $4.86 USD per pass. Measured against Claude Opus 5.5 alone at `medium`, the prompted version was 32% cheaper (95% interval 29% to 35%) and 4.2 points lower (1.3 to 7.1). The unprompted version was 30% cheaper (27% to 33%) and 3.3 points lower (0.8 to 5.8).

Two cautions apply. First, costs assume 5-minute caching with each request priced on its own prompt length, and omit session runtime and the evaluation's extra tool-call check; including the check shrinks the prompted saving to 27% (25% to 30%). Second, safety-check stops, safeguard refusals and voided attempts all counted as failures, and only subagent setups were voided. The prompted one had 72 voids in 2,010 attempts, 57 of them in one run. Rerunning that part left a 3.6-point gap (1.0 to 6.3), and excluding stopped and voided attempts on both sides left 1.7. The rules explain only part of the loss.